**If I tell Claude I want more content, what does it base the new posts on? I haven't hooked up any analytics.**

Under the social-content-engine skill in Anthropic's Small Business plugin, a request for "more" is met by extending the themes already on the calendar, not by inventing a new content strategy. Claude is told to look at what performed, keep the shape of it, and change the subject. Since your analytics are not connected, Claude asks which posts you liked. The skill describes that answer as "a real signal" and notes that it "costs one question." Your favorites then serve as the pattern for the additional posts.